Tomasz, a graduate student on Claude's Free plan, heard from a lab mate that Claude can load packaged procedures for recurring jobs such as building spreadsheets. He assumes that this needs a paid subscription and wonders whether to upgrade.

He does not have to. The feature is called skills: folders of instructions, scripts, and resources that Claude loads when a specialized task calls for them. Skills are available to users on the Free, Pro, Max, Ultra, Team, and Enterprise plans, so a Free account qualifies just as the paid tiers do.

One condition applies on every one of those plans: skills require code execution to be enabled. If Tomasz wants to use skills in Claude, the thing to check is whether code execution is turned on, since his plan already includes the feature.